An engineer at a private equity firm is reading through Anthropic's anthropics/financial-services repository before his team adopts it. He has found a command that checks spreadsheet models, and he wants to know where the auditing work is actually defined, since the command file is only a few lines long.

The `debug-model` command in the financial-analysis plugin hands the work to a skill, another kind of component that the repository's vertical plugins bundle alongside slash commands and data connectors. Its instruction to Claude begins:

```
Load the `audit-xls` skill with scope **model** and audit the specified financial model
```

Two details matter for his review. The skill to load is `audit-xls`, and the scope is set to **model**. The target is whichever financial model the user specifies. To understand the command fully, he needs to read `audit-xls` as well as `debug-model.md`.